**What are all these files in my hill-climbing round folders, and when does each matter?**

Each round of `/claude-api hillclimb` has its own `vN/` directory, and its contents follow the timeline of the round:

- `change.*` is written in the main session, after the change is applied and before the runner launches.
- `progress.txt` mirrors the runner's progress line, `k/N done ... ~Ns left`, while the eval is running.
- `results.jsonl` is checked once the runner exits and should have N×R rows, cases times reps.
- `summary.json` is checked at the same point and should exist.

A short `results.jsonl` means the round is incomplete. Re-launch the same runner command and it continues from where it stopped.